**Q: I maintain one Messages API codebase that runs against several clouds. How portable is Claude's web fetch tool?**

The Messages API supports web fetch, the tool that retrieves webpages and PDFs, with all models on each of these platforms: the Claude API, Claude Platform on AWS, Claude Models on Google Cloud (Anthropic managed), and Microsoft Foundry, whether hosted on Anthropic or on Azure.

One exception concerns versions. Azure-hosted Foundry deployments support only `web_fetch_20250910`, with no dynamic filtering, response inclusion or cache bypass. A definition shared across all of these platforms therefore needs the basic version:

```json
{
  "type": "web_fetch_20250910",
  "name": "web_fetch",
  "max_uses": 5,
  "citations": {"enabled": true}
}
```

To use a later version such as `web_fetch_20260318` elsewhere, keep the basic `type` for Azure-hosted deployments.